A sheet built from your own data starts with giving Claude the numbers you already have. Two other details improve the result: the purpose of the sheet and the things you want it to track. This advice applies when you ask Claude to build a tracker, budget, or model in Claude Sheets, Claude's built-in spreadsheet, which is in beta for Pro, Max, Ultra, Team, and Enterprise plans.